**Q: We're backing Claude's memory with a database instead of files on disk. Does that let us skip the security work?**

No. The Claude API memory tool (`memory_20250818`) is client-side whatever storage sits behind it. Claude only requests file operations in `tool_use` blocks, and your application executes each one. Since your code does the reading, writing and deleting, the safeguards are yours to build.

Validate every path in every command, because a path like `/memories/../../secrets.env` aims outside the `/memories` directory. Track file sizes and cap how large a file can grow. Periodically delete memory files that have gone unaccessed for a long time. For stronger guarantees against sensitive data being stored, strip it in validation code before your handler writes.